**When can the old agent's block come out of my config?**

*I'm moving deployments to a new agent with the Anthropic Terraform provider and don't want to lose them. At what point do I delete the old HCL?*

Delete it only after a first apply has succeeded with the old block still present. That first apply carries three changes:

* a resource block for the new agent,
* each deployment's `agent` argument pointed at the new agent, with `version` changed too wherever the argument sets it,
* `deletion_protection = false` on the old agent.

When it completes, remove the old agent's resource block and run a second apply. Removing the block earlier is costly: destroying an agent permanently archives all of its deployments, and the plan doesn't show it.